When a clinic needs papers from a client against a deadline, the letter should say why, as in "We need these by [date] so we can file your answer before the court deadline." Alongside the send-by date, the client gets a list of documents, delivery options (clinic drop-off, email or the next appointment), and an invitation to phone if they lack some items or aren't sure what is meant. These elements make up the document request template in `client-letter`, a skill in Anthropic's legal-clinic plugin (anthropics/claude-for-legal).